# Which Compliance API activity type answers the question?

The Claude Compliance API endpoint `GET /v1/compliance/activities` accepts an `activity_types[]` query parameter that limits the feed to chosen types. It cannot be combined with `exclude_activity_types[]`. The guide below matches questions about Google Drive integrations and RBAC (role-based access control) groups to the right type.

**Was the Google Drive integration switched off, or only reconfigured?** Choose `claude_gdrive_integration_deleted` for an integration that was disabled for the organization; its `folder_id` names the previously connected folder when that is known. Choose `claude_gdrive_integration_updated` for a configuration change. Both types carry a required `integration_id`, and on both `folder_id` may be missing or null.

**Did an admin look at the groups overall, or at the people in one group?** The type `group_list_viewed` covers an admin viewing the list of RBAC groups, and it has no `group_id` field. The type `group_member_list_viewed` covers an admin viewing one RBAC group's members, and its `group_id` says which group.

**Did a group lose its shared skills or plugins?** One type covers both: `group_skill_shares_revoked`, recorded when an RBAC group's skill shares in one organization were revoked in bulk. Its `revoked_count` adds distinct skills and plugins together, matching the combined size of `skill_ids` and `plugin_ids`. For a skills-only figure, count the entries in `skill_ids`.

A request for the two admin-view types looks like this:

```
GET /v1/compliance/activities?activity_types[]=group_list_viewed&activity_types[]=group_member_list_viewed
```

A page can hold fewer than `limit` activities while `has_more` is `true`, so continue paging until `has_more` is `false`.